**I left our nastiest ticket out of the effort test sample because it felt like an outlier. Reasonable?**

Put it back in. A Claude API effort sweep, which replays one sample at each `output_config.effort` level, should include at least one case you know to be hard. Cost-quality curves are flattest on easy tasks, so a sample of routine tickets tends to make the levels look alike. The hard tail of the workload is where higher effort earns its cost, and without such a case the test can miss that. Including it doesn't presuppose the outcome: hard work doesn't automatically need high effort, and the sweep is what tells you.